The **Test users** list of your test app is one prerequisite for checking connector sign-up with Claude, a Claude Platform beta, on your test server. The Claude account that you test with needs an email address that appears on this list and that has no account on the test server. You also need a browser that isn't logged in to your product. Deploy your changes to the test server before you begin the check.